**Layout of the agent-sdk-workshop README template**

The agent README template in anthropics/agent-sdk-workshop, a fill-in outline for documenting a workshop agent, places four headings after the agent's title and one-sentence description. In order, they are:

1. "The scenario"
2. "How to run"
3. "What to tinker with"
4. "The edge case to watch"

An author completes each part for the specific agent being documented, replacing the template's prompts and bracketed placeholders with real content.